**Q: Why does cubic's co-founder call code review the bottleneck? I always thought writing the feature was the slow part.**

Allis Yao, co-founder of the Claude-powered code review platform cubic, said that writing speed used to be the main concern and that autogenerated code changed this. In Anthropic's case study on cubic she put it this way: "Code review became the biggest bottleneck for engineering teams. Before it was always about how quickly you could write a feature." With autogenerated code, she said, "the focus shifts to quality—ensuring the architecture is sound, the code is bug-free, and it actually does what you intended." Her three quality concerns are therefore sound architecture, bug-free code, and code that matches the developer's intent.